Because reconciling without a ledger does not amount to a close, Anthropic's small-business plugin rules out a partial packet when no ledger can be reached. Claude is instructed to halt, describe the gap by category, and offer month-end-prep's CSV path. In the opposite case, with two ledgers connected, the instruction is to ask the owner which holds the books being closed and to name that ledger in the close packet. Both rules are written into the close-month skill.